Suppose a user begins connecting Claude to their account, logs out in another tab, and then approves your app. The callback arrives with a code, but the browser's session no longer holds the account that you stored at the start. Leave the code unused and send the browser to an error page. Do the same if the session now holds a different account. Sign in with Claude, a beta service, requires this comparison before Step 3, the exchange of the code for an ID token.